**What do I do when one hill-climbing eval needs more than the two-hour limit?**

*Our suite is big. In `/claude-api hillclimb` the background `Bash` call normally tops out at a `timeout` of 7200000 ms, and we won't always finish in that window. Must we split the eval by hand?*

Re-launch the identical command after the runner is stopped. Resume works at the level of (case, rep), meaning one eval case and one repetition of it, and it is idempotent at that level, so the second launch picks up where the first one stopped instead of starting the round over.

The same remedy applies when the runner exits but `vN/results.jsonl`, the round's results file, has fewer than the expected N×R rows. Run the command again, then recheck the row count.